Planning a finance connector for an expense-management product, a product engineer wants to offer every customer a breakdown of Claude spend per project and cost code. First she has to know which customers can supply that data.

Not all can. Grouping Usage and Cost Analytics API reports by project, and grouping them by project tag (a label such as `cost_code` on a claude.ai project), are both in beta under the header `analytics-usage-cost-2026-08-24`. They are available only to Claude Enterprise organizations with access to project tags. Such a customer provides an Analytics API key with the `read:analytics` scope, and a parent organization's key can't report by project tag.

A customer with a Claude Console organization needs another path in the connector: the Usage and Cost Analytics API breaks its cost down by workspace.